Before installing a prospecting plugin for his team, Devon, an operations manager at a staffing agency, wants to know about any caveats: whether advice on pricing tiers might lean a certain way, and who sets the rules for letting recipients opt out of emails.

The Claude marketplace listing for Deepline addresses both. It states that "Plan comparisons may promote Deepline's paid plans," so Devon should read any comparison of plans with that in mind. It also states that "Your sending platform's unsubscribe rules apply to outreach." That means the opt-out rules of whichever service Devon's team uses to send messages govern outreach done with Deepline, and he should check that platform's unsubscribe rules before his recruiters contact anyone.